To have one Claude Tag credential cover all hosts beneath a domain, however deeply nested, put a wildcard such as `*.example.com` in its `allowed_hosts` list. That wildcard leaves out the bare domain, so a request from Claude to `example.com` isn't matched by it. To restrict the credential to a single host, write the name exactly, as in `api.example.com`. Both forms are accepted by the Claude Tag API, which is in beta for Claude Enterprise organizations and no others.